A session may expose a tool called `search_docs` from more than one MCP server, so an agent looking for Claude Platform documentation has to check where the tool comes from. The test is whether the string `claude-platform` appears in the name of the server. If it is absent, the tool is some other server's. Only with that string present can it be treated as a tool of the Claude Platform docs MCP server.